**From element list to trial outline**

A civil element chart sets out what a party must prove, one element to a row, with the evidence for and against each. The `/claim-chart` skill in Anthropic's claude-for-legal repository, part of its Litigation Counsel plugin, instructs Claude to settle what the rows are and then to frame them for the stage that the case has reached.

Two guardrails govern the rows. The first concerns jurisdiction. The skill's element list is a baseline, so the controlling pattern instruction or statute must always be confirmed. CACI, NYPJI and federal circuit pattern charges are examples of pattern instructions. Whichever authority controls is named on the chart's `_elements` sheet. The second guardrail concerns scope. The chart covers pleaded counts only, and a count missing from the complaint is not added merely because the facts might support it, which the skill calls "a different analysis." Affirmative defenses come with one more requirement, a note on who carries the burden. For most of them it is the defendant, although raising a defense may shift a burden to the plaintiff.

Framing is handled in Step 5 of the civil workflow, where Claude asks for the phase: pre-filing or pleadings, discovery, motion for summary judgment (MSJ), or trial. The answer leaves the chart unchanged and alters only how the output is framed.

At trial, the framing is the order of proof. Each element is matched to the witness or exhibit that proves it, and the output addresses who authenticates the evidence and what the foundation is. Read this way, the chart serves as the trial outline.